**How to Change a Claude Tag Bundle's Name, Description or Instructions**

Claude Tag Bundles live under `/v1/organizations/claude_tag/bundles` in Anthropic's beta organization API. The Update Bundle endpoint edits three properties of a Bundle: its name, its description and its instructions. Plugins, GitHub repositories, credentials and domains are changed through their own endpoints.

1. **Address the Bundle.** Send the request to its identifier:

   ```
   POST /v1/organizations/claude_tag/bundles/{bundle_id}
   ```

2. **Include only the fields to change.** The update is partial, so any field left out of the request stays as it was.

3. **Clear a field explicitly.** Omitting `description` or `instructions` does not erase it. Null or an empty string does, and this body uses one of each:

   ```json
   {
     "description": null,
     "instructions": ""
   }
   ```

4. **Check for a 400.** Some Bundles are managed in claude.ai, and an update of one of these returns 400. Update Bundle Plugins and Update Bundle Repositories respond to such Bundles in the same way.

5. **Allow for sessions in progress.** New instructions apply to sessions that start after the change. A session that is already running keeps the instructions it started with, so a test of the new wording needs a newly started session.

6. **Coordinate with other editors.** When two updates arrive, the later one wins. If two administrators each send new `instructions` for the same Bundle, the second request's text is the one that remains. Update Bundle Plugins and Update Bundle Repositories follow this rule too.